Tracking adoption, diagnosing errors and latency, and splitting usage by product are the tasks a connector developer can handle from a dashboard covering performance across Claude product surfaces. The dashboard is for connectors that have been published in Claude's connectors directory of Model Context Protocol (MCP) servers. Anthropic's name for the feature is observability for developers building connectors.